When a member edits an existing share of their plugin in claude.ai, the time reported by the Claude Enterprise Plugins API moves to that edit. For an unchanged share, the time is when it was first given. That value is `granted_at`, and it sits beside `plugin_id` and a `target` such as `{"type": "organization_member", "user_id": "user_..."}` that names the recipient. The object holding these fields has the `type` value `plugin_share`.